Drafting a social media post, scheduling it and publishing it with JuzPost are covered by one skill in the JuzPost - Social Media Scheduler plugin for Claude. Its reach spans Instagram, YouTube, TikTok, Facebook, LinkedIn, X, Bluesky, Pinterest, Tumblr, Threads and WordPress, and it includes a step of confirming with the user. That skill is named `social-media-scheduler`.